Nothing is saved from a Claude API message thread request that hits its threshold compaction trigger (beta, `compact_20260112` edit), so a second attempt at a missing summary starts from the same point as the first. Success is not guaranteed: requests that include `tools` are one case where the summary call can fail again. If safeguards refused the summary (`stop_reason` of `"refusal"`), another refusal is possible and the other recovery options are better. To retry a continue request, send it again with the same `previous_message_id`.